**Q: I figured `mocks/.replay/` was a cache and added it to `.gitignore`. Now CI scores for my plugin wobble. Related?**

Quite possibly, and that folder belongs in version control. In Claude Code's `claude plugin eval`, a `type: agent` MCP mock answers by calling the judge model, so its output differs from run to run. After you copy a recorded answer into its `.replay/<server>/` directory, later runs answer the identical call from the recording and make no model call for it.

If CI doesn't have those files, it has nothing to replay. Remove the ignore rule and commit `mocks/.replay/` along with the rest of `mocks/` so CI runs are repeatable. The `ADOPT.txt` file in the results directory's `mock-recordings/` tells you where each recording goes.